**Filling in the escalation field**

A developer at a ski-rental chain is building an onboarding wiki for new administrators. One row covers stopping Claude activity recording, and the column headed "if this fails, contact" is still blank. During a dry run, she could not switch the setting off at all.

The setting is the Compliance API, which records organization activity and exposes it through the Activity Feed. It is normally disabled with the same **Compliance API** toggle that enabled it. When an organization cannot turn it off, the people to ask are its Anthropic account team or Anthropic support at https://support.claude.com, so those two belong in the blank column.

The wiki can also note one known cause: a Claude Console organization with Enterprise Frontier Safeguards cannot turn off the Compliance API itself, because Safety Cases and Access Transparency need it.